**Tool results in Programmatic Tool Calling**

Programmatic Tool Calling (PTC), where Claude writes code that invokes tools through the beta messages API, leaves the application responsible for returning tool results. The application sends them through the Claude API no matter which caller made the call. What differs is who sees them, according to the Claude Cookbook tutorial of November 24, 2025. Results of `direct` invocations, made by the model itself, are seen by the model. Results of `code_execution_20250825` invocations, made by code, are seen only by the code execution container.